The trade-study-report skill, which ships in Anthropic's Claude for Manufacturing plugin, accepts engineering judgment as a basis for scoring a design option against a criterion. It attaches one condition: the cell has to say explicitly that the score is judgment. According to the skill, such a score is legitimate input and stops being legitimate the moment it is presented as though it came from analysis, meaning a simulation result, a test result or an `analysis_results` value from the variant manifest.